# Worked Example: Scheduling 250 Zoom Meetings in a Day

Suppose a Server-to-Server OAuth app must create 250 meetings through the Zoom REST API in one day. The `build-zoom-rest-api-app` skill, part of the partner-built Zoom plugin in anthropics/knowledge-work-plugins, gives four rules that shape the job.

**How many hosts?** Create and update operations on meetings and webinars are capped at 100 per user per day, and the count resets at 00:00 UTC. One host cannot take 250 creations in a day, so the job needs at least three. Spreading bulk work across different host users is what the skill recommends.

**How is the host named?** The `me` keyword is forbidden to Server-to-Server OAuth apps, so each request carries a real `userId` or email. The rule is reversed for user-level OAuth apps, which must use `me` or receive an invalid token error, while account-level OAuth apps can use either.

```bash
curl -X POST "https://api.zoom.us/v2/users/HOST_USER_ID/meetings" \
  -H "Authorization: Bearer ACCESS_TOKEN" \
  -H "Content-Type: application/json" \
  -d '{
    "topic": "Team Standup",
    "type": 2,
    "start_time": "2025-03-15T10:00:00Z",
    "duration": 30
  }'
```

**Which clock applies?** The `start_time` above has the form `yyyy-MM-ddTHH:mm:ssZ`, so it means 10:00 UTC. Written without the `Z`, as `yyyy-MM-ddTHH:mm:ss`, it would be local time interpreted through the `timezone` field. If the job later pulls reports, it should check each endpoint's API reference, because some report APIs accept only UTC.

**Who else is affected?** Rate limits belong to the Zoom account, and every app on that account shares them. A heavy batch can therefore impact other apps, and the skill advises monitoring the `X-RateLimit-Remaining` headers proactively.